# The anatomy of a Claude Code plugin, and where to see finished ones

Every Claude Code plugin starts from a directory called the plugin root. Inside it, a `.claude-plugin/` folder holds `plugin.json`, the file known as the manifest, which names the plugin. A small manifest looks like this:

```json
{
  "name": "my-plugin",
  "description": "Migrated from standalone configuration",
  "version": "1.0.0"
}
```

For the complete list of `plugin.json` fields, along with the path rules and directories, consult the Claude Code plugin manifest reference.

Components sit at the plugin root, next to `.claude-plugin/` and not inside it. Skills go in `skills/`, agents in `agents/`, hooks in `hooks/hooks.json`, and MCP server configuration in `.mcp.json`. Those four aren't the whole range: LSP servers and user configuration can be part of a plugin as well. One skill alone is enough to make a plugin, and the other component types can be added when they are needed. Skills and agents take the plugin name as a prefix, so a `hello` skill in this plugin runs as `/my-plugin:hello`.

Reading a finished plugin is a good way to see how these pieces fit. Anthropic keeps its own plugins on GitHub in the `anthropics/claude-plugins-official` repository, under the `plugins` directory:

https://github.com/anthropics/claude-plugins-official/tree/main/plugins

The plugins there are complete worked examples of this layout. Two that a developer can open and study are `feature-dev` and `code-review`.